A university library's IT group normally issues certificates through a chain: a root signs an intermediate, and the intermediate signs each server. They planned to register the root for their catalog-search tunnel and serve a certificate from the intermediate.

MCP tunnels on Claude Platform (research preview) do not allow that arrangement. The server certificate, which the tunnel proxy presents during inner TLS, must be signed directly by a registered CA, with no intermediates in between. Two extension rules apply as well. `AuthorityKeyIdentifier` must be present and match the CA's `SubjectKeyIdentifier`. `ExtendedKeyUsage` is checked conditionally: if the extension is present, it has to include `serverAuth`.

The group should therefore issue the server certificate straight from the CA registered on the tunnel and compare the two key identifiers before deploying. These rules concern certificates from one's own PKI, since the setup component generates compliant ones automatically.